**Glossary of access, tracing, and data terms for Claude in Microsoft Foundry**

**`apim-request-id`.** An HTTP response header holding the Azure API Management identifier for a request. Support needs it together with `request-id` to locate the request across both Anthropic and Azure systems.

**Covered Model.** A model that requires 30-day data retention unless you qualify to use it with zero data retention. Claude Opus 5.6 is one. Your account team answers whether you qualify.

**Deprecated, Retired.** Lifecycle terms defined on Anthropic's Model deprecations page. The dates on that page apply to Microsoft Foundry. When Foundry has a date of its own for a model, Deprecation history gives it.

**HIPAA readiness.** A data handling arrangement that organizations handling protected health information (PHI) can request. Claude in Microsoft Foundry counts as an eligible service only when you meet the requirements.

**Legacy zero data retention (Legacy ZDR).** The other data handling arrangement available on request. It is limited to eligible customers and is subject to Anthropic's approval.

**Microsoft Entra ID token.** One of two ways to authenticate, the other being an API key. It lets Azure role-based access control (RBAC) manage access and integrates with your organization's identity management. You enable Entra ID authentication on the Foundry resource, obtain an access token, and send it as `Authorization: Bearer {TOKEN}`.

**`request-id`.** The other request identifier in Foundry's response headers, used for debugging and tracing. It is quoted to support alongside `apim-request-id`.

**`usage`.** An object in the response body. Foundry responses follow the standard Claude API response format, and this object is part of it.